Dispatchers at an airport shuttle service refresh airline pages all day to catch delays. The company's one developer wants an agent to do the looking, and her only route to Claude is Microsoft Foundry hosted on Azure.

The browser toolset in the Python or TypeScript SDK fits: Claude navigates and reads webpages through a driver that she supplies. The browser and computer use SDK toolsets are in beta, and Foundry hosted on Azure has the shortest model list of any supporting platform. It names seven models, through the Messages API: Claude Opus 5.5, Claude Opus 5, Claude Opus 4.8, Claude Sonnet 5.6, Claude Sonnet 5.5, Claude Sonnet 5 and Claude Haiku 5.5.

She should pick from those seven. Sample code that sets `model="claude-opus-5-6"` needs editing first, for example to `claude-sonnet-5-6`, because Claude Opus 5.6 is not on this list.